**How `auto` decides a call in Claude Managed Agents**

`auto`, the Claude Managed Agents permission policy written `{"type": "auto"}`, has the server evaluate tool calls one at a time. The evaluation considers the call's input and the content of the session up to that point. As a result, two calls to the same tool can be treated differently. Every call ends in exactly one of three outcomes: it runs, it is denied, or it pauses for the client's approval.